**My monitor for Claude Managed Agents marks a session as paused when `list_cost` equals the budget cap, but sometimes the session is still working. What am I missing?**

Rounding. The `list_cost` that a session reports, its consumption priced at public list rates, is rounded to the nearest cent and can differ from the exact amount by up to half a cent in either direction. Budget enforcement compares exact amounts. A session just under its cap can therefore report a figure equal to the cap without being paused. Have the monitor watch for `stop_reason: budget_reached`, which accompanies the `idle` status at the cap. The 400 returned for a `user.message` at the cap is the other reliable signal.